**Questions and answers: giving a Claude API agent many tools and many instructions**

*My agent has access to a large catalog of tools, but a typical request needs two or three. Do all the schemas have to go into context?*

No. Tool search on the Claude API is meant for this case: many tools are available, only a few matter for any one request, and you don't want every schema in context upfront. Claude searches the tool set and loads the schemas that are relevant.

*Could my harness simply swap the tool list between turns instead?*

It could, but there is a cost. Prompt caching works by matching the prefix of a request, and adding or removing tools in the middle of a session invalidates the cache. Tool search avoids that because it appends tool definitions rather than swapping them, which leaves the existing cached prefix as it was. When an agent needs to discover tools dynamically, tool search is the feature to use.

*What about long instructions that apply to only some tasks?*

Put them in Skills. A skill is a folder containing a `SKILL.md` file with task-specific instructions. By default only the skill's description sits in context, and Claude reads the full file when the task calls for it.

*Are tool search and Skills alternatives to each other?*

They follow the same idea but cover different material. Each keeps the fixed context small and brings in detail on demand. Tool search does this for tool schemas, and Skills do it for task-specific instructions. An agent whose tool count is growing needs the first, and an agent whose instruction set is growing needs the second.